# How to review an agent's tool settings with the `anthropic_beta_agent` data source

These steps use the Anthropic Terraform provider (public beta) to read the tool settings of a Claude Managed Agents agent. Every attribute examined from step 2 onward is read-only.

**1. Retrieve the agent.** The only required argument is `agent_id`, the agent's unique identifier. Omitting the optional `version` returns the most recent version.

```hcl
data "anthropic_beta_agent" "reviewed" {
  agent_id = var.agent_id
}
```

**2. Find the tool configs.** They are under `tools.agent_toolset_20260401.configs`. Both `tools` and `configs` are lists.

**3. Check `grep` and `read`.** Each of these configs has two attributes to look at. One is the Boolean `enabled`, and the other is `permission_policy`, which is the permission policy for tool execution.

**4. Open each `permission_policy`.** For `glob`, `grep`, `read` and `web_fetch` alike, it has the attributes `always_allow`, `always_ask` and `auto`. There is nothing deeper to read, because the nested schemas of these three list no fields.

**5. Move to `web_fetch.url_sources`.** This attribute describes where the URLs that the tool may fetch can come from. It divides into `client_tool_results`, `server_tool_results` and `user_input`.

**6. Look at `user_input`.** It answers whether URLs written in the text of user messages may be fetched. A null value means that it was not set, and in that case such URLs are allowed.